**`confirm` under early start**

`confirm` is the approval callable you can configure for an SDK toolset, and early start doesn't bypass it. Early start is the tool runner option (`run_tools_eagerly`, TypeScript: `runToolsEagerly`, passed with `stream`) that lets a browser or computer call begin during streaming. For these beta toolsets in the Python and TypeScript SDKs, the URL policy, the file policy and `confirm` are still called before a call runs. Only the timing shifts: `confirm` may be invoked while Claude's response is still streaming.